**Learning which integration to name before analysis begins**

Two problems can waste time early in financial work with Claude: asking for an analysis whose inputs cannot be retrieved, and not knowing which data integration suits the task. Both are prevented by starting the session with questions about access. The user might ask whether Daloopa can supply segment data, or which S&P Global financial data comes through Kensho. This preliminary step, confirming data availability, belongs before the first analytical request.